**Q: I've been wiring up integrations for years, and I'd bet MCP support was a big part of why Zapier went with Claude. True?**

Yes. Anthropic's Claude Enterprise case study calls Claude's integration with the Model Context Protocol (MCP) equally important to the artifacts, features and reasoning that set Claude apart, and invaluable for Zapier's complex technical environment. Reid Robinson, Zapier's Lead Product Manager of AI, said, "Claude's ability to work with MCP servers is incredibly powerful," and noted that it enables connections across Zapier's internal tools and data sources.

One everyday example is search. Zapier team members use the Zapier MCP in Claude to search Slack by keyword.